**Q: Did the amount of text Claude can take in at once matter when Dolly chose it for grading? I'd guess it did.**

It did. Owen Morgan, co-founder and CTO of the education company Dolly, said in Anthropic's case study that "Claude's large context window was crucial." The context window is the amount of material a model can take in for a single prompt. Morgan explained that it lets Dolly include full essays, curriculum standards and historical student performance in a single prompt without losing focus on the grading task. This is Morgan's account of Dolly's use of Claude in Amazon Bedrock; Anthropic's case study does not name a Claude model version.